# The directory and your Claude organization

A Claude Team or Enterprise organization can meet Anthropic's directory, where plugins are listed publicly, from two sides. It can use the directory as a source of plugins for its members, and it can submit a plugin of its own for a listing.

**Using the directory as a source.** Anthropic checks the plugins listed in the directory with automated validation and a security scan. Both checks run on every version, so an update to a listed plugin goes through them as well. This review process is the information to weigh when an organization is deciding whether to keep the directory as a plugin source.

**Submitting to the directory.** A public listing starts with a submission through the developer portal. In organization settings, the **Directory** item opens the portal for members with permission to submit. This route differs from **Publish to org**, which a member uses to publish a plugin to their own organization under its **Publishing** setting.

**How this relates to plugin availability.** Availability is the per-plugin setting in **Organization settings > Plugins & skills** that decides what members can use in claude.ai and Cowork. Its values are **Not available**, **Available to install**, **Installed by default**, and **Required**. Directory submissions are controlled separately from it, as are connectors, Claude Code policy, and monitoring. An Owner who wants a plugin in front of colleagues sets its availability, and a member with permission to submit who wants it listed publicly goes through the developer portal.